A brainstorming tool shows three helper agents writing slogans side by side. Two bugs turn up: sentences from different helpers get spliced together, and the loading indicators keep spinning after the helpers stop. The code appends everything to one global buffer and waits for each connection to close.

Both problems have a set remedy in Claude Managed Agents (beta). In a multiagent session each subagent has its own thread stream, which delivers live previews when opened with the `event_deltas[]` parameter. Run one accumulator, the object that assembles deltas into text, for every connection, so three helper streams get three accumulators. For the ending, leave the read loop when `session.thread_status_idle` arrives on that thread's stream. The event includes a `stop_reason`, which should be checked as it would be for the session-level idle event, since `budget_reached` means the thread paused at the session's shared budget.